The customize skill of the litigation-legal plugin (Anthropic's claude-for-legal repository) starts by having Claude read two files: the plugin config and the shared company profile one directory level above it.

```
~/.claude/plugins/config/claude-for-legal/litigation-legal/CLAUDE.md
~/.claude/plugins/config/claude-for-legal/company-profile.md
```

When the plugin config is missing, or still holds `[PLACEHOLDER]` values, Claude is told to reply: "You haven't run setup yet. Run `/litigation-legal:cold-start-interview` first — customize is for adjusting a profile you already have."